Three icons are planned for an aquarium's internal tools page: a building, a team and a single person. Each should show how widely a keeper passed along a Claude extension she made herself.

Those icons match the data in the Plugins API for Claude Enterprise. `GET /v1/organizations/plugins/{plugin_id}/shares` lists the shares of a member-owned plugin, and the `target` of each share names one of three audiences:

- `organization`: every member
- `rbac_group`: a group
- `organization_member`: one named member

A share with one colleague has a target like this:

```json
{ "type": "organization_member", "user_id": "user_01WCz9BvGLdMYRUMmcAxMWvW" }
```

To fill a tab that shows only one audience, such as teams, the page can narrow the list with the `target_type` filter set to `rbac_group`. The request needs an Enterprise Admin API key that holds the `read:plugins` scope.